Lower quality and missing answers are the two prices of bounding a Claude API task. Quality can slip when the model feels pressure to finish, as it may when shown a signal like a task budget or a last-call message. An answer goes missing whenever an enforced cutoff, called a stop, fires; a cap on calls per task is one such cutoff. Running the eval is how a developer checks both effects.